An engineering manager is writing an onboarding guide and wants one line per customization option in Claude Code, so that new hires know which tool does which job.

Anthropic's June 18, 2026 article on steering Claude Code assigns each method a purpose:

- CLAUDE.md files hold always-on project context.
- Rules hold hard constraints.
- Skills hold reusable procedures.
- Subagents handle delegated work.
- Hooks perform deterministic automation.
- Output styles or system-prompt appends make global changes.

The split matters because the methods differ in when they load and how much context they cost. With this list, a new hire can place "all API handlers must validate input with Zod" in a rule, a deploy checklist in a skill, a log analysis in a subagent, and a linter run in a hook.